**Why distinct counts are not always added across days**

Adding daily distinct counts can count the same item twice if it appears on several days. For multi-day user activity, the Claude API avoids that: such a field is recomputed exactly for the window, approximated (typical error below 2%), returned as null, or, for creation-event counts whose days cannot overlap, given as an exact per-day sum. The description of each field identifies its method, and addable counters are simply totalled. These rules define rollup mode, triggered by `starting_date` on the beta List User Activity endpoint, `GET /v1/organizations/analytics/users`, which needs Claude Enterprise and the `read:analytics` scope.